**Does my Claude plan work with Claude Code inside PyCharm?**

*I live in PyCharm and barely touch a standalone terminal. Can I use Claude Code there on my Ultra plan, and does it get its own quota?*

Yes to the first, no to the second. Individual Pro, Max, and Ultra plans cover Claude Code in supported IDEs. Those include VS Code, Cursor and other VS Code forks, and JetBrains IDEs such as IntelliJ and PyCharm. Install and set up the extension for your IDE, then log in with the same Claude credentials you'd use in the terminal.

There is no separate IDE quota. Whatever you do with Claude Code in PyCharm counts toward the same usage limits that Claude and Claude Code share.